Every inbound message at a city's pothole-and-streetlight hotline must end up as a record: a new report, an update, or a handoff to staff. Nobody reads the model's prose, so a friendly text reply means a lost complaint. The developer can't know in advance which of the three functions fits.

In the Claude Messages API, set `tool_choice` to `any`. Claude must then call one of the provided tools, it chooses which, and a response without a tool call is not allowed. In the Python SDK's `client.messages.create` call:

```python
model="claude-opus-5",
tools=tools,
tool_choice={"type": "any"},
```

This is forced tool use, so the model matters. Claude Opus 5 accepts it. Claude Fable 5.2 and 5.1, Claude Mythos 5.2 and 5.1, Claude Opus 5.6 and 5.5, and Claude Sonnet 5.6 and 5.5 return a 400 error, regardless of thinking settings. On models that accept it, manual extended thinking (`thinking: {type: "enabled"}`) also produces an error.